**I'm on Claude's Free plan. Claude for Outlook installed without complaint, but the pane just sits there showing a code. Is it broken?**

This is the expected behavior for a Free account. Claude for Outlook is not available on the Free plan: you can install the add-in, but you cannot finish signing in. After you select "Connect" on the page that opens in your browser, that page says which plans include the add-in and links to the upgrade page. Meanwhile, the Claude pane in Outlook keeps showing your sign-in code until it expires.

The add-in is generally available on Pro, Max, Team, and Enterprise plans, so upgrade and sign in again. If you also belong to a Team or Enterprise organization, you can choose that organization through "Try a different account" and avoid upgrading.